Lessons learned from Anthropic's customers, combined with insights from the company's Applied AI team, supply the basis for Anthropic's advice on taking agentic coding tools like Claude Code beyond a small group of early adopters. Technical leaders can find that advice, presented as best practices for an organization-wide rollout, in the Anthropic guide named "Scaling Agentic Coding Across Your Organization."